**Handling transcripts and languages with the Zoom Video SDK**

Transcription messages reach a Windows Zoom Video SDK app as `ILiveTranscriptionMessageInfo*` objects through two delegate methods: transcription messages via `onLiveTranscriptionMsgInfoReceived`, and original language messages via `onOriginalLanguageMsgReceived`. A status change calls `onLiveTranscriptionStatus`, and a new spoken language calls `onSpokenLanguageChanged`. On a transcription error, the SDK hands over both the spoken and the transcript language through this `IZoomVideoSDKDelegate` method:

```cpp
void onLiveTranscriptionMsgError(ILiveTranscriptionLanguage* spokenLanguage,
                                 ILiveTranscriptionLanguage* transcriptLanguage) override {
    // Called on transcription error
}
```